Three or more customers reporting the same issue is enough of a pattern to warrant escalation, as is a problem that returns after it was supposedly fixed or one whose severity keeps rising. Delay is a separate reason: a ticket left open past its service level agreement (SLA), an unreasonably long wait for the customer, or normal support channels that are making no progress. The customer-escalation skill, which ships in Anthropic's customer-support plugin in the anthropics/knowledge-work-plugins repository, labels these two groups Pattern and Time.